After editing the lists in the warmup exercise of Anthropic's agent-sdk-workshop repository, a junior developer named Kofi sees the agent's behavior change but can't tell how a string in a list becomes an SDK setting. He goes looking for the on/off checks he saw in the guided demo.

Those checks belong to the guided demo. Its `build_options()` function, in `01-guided-demo/agent.py`, checks three booleans and sets SDK options directly. The breakouts work through a translation step instead: `_build_options()`, in `02-breakouts/_shared/agent_base.py`, reads the lists you filled in and translates them into SDK options.

So when Kofi changes `TOOL_CATEGORIES` or `SUBAGENTS` in `00-warmup`, the place to trace the effect is `_build_options()`. Opening it next to `build_options()` shows that both routes finish by building the same `ClaudeAgentOptions` shape.